**Q: Ran `claude --debug` to see why my plugin's MCP server won't start. Nothing extra shows up in my terminal. Is the flag broken?**

The flag is working as designed. In Claude Code, `--debug` doesn't print to the terminal, and its output goes to a log file. Start Claude Code with the flag:

```shell
claude --debug
```

Then open `~/.claude/debug/<session-id>.txt`, where `<session-id>` stands for the session's ID. The error that the plugin's MCP server printed during startup is in that file.

One exception affects a plugin's stdio server. If a connection to it failed less than 15 minutes before you ran `claude --debug`, Claude Code doesn't start it, so choose **Reconnect** from the server's menu in `/mcp` before you open the log.